A product manager at a furniture shop reviews every revision of the Claude-powered assembly helper. She asks the engineer to paste before-and-after text into a slide with a sentence of reasoning, which costs him time each round.

The hillclimb eval report can carry all of it. In the hillclimb/v2 `state.json`, a `Variant` (one revision) takes an optional markdown `change_rationale`, which is rendered above the `diffs`. Two views of the change live in `diffs`:

```ts
change_rationale?: string,
diffs?: {
  incremental: [{ rel_path: string, unified_diff: string }],
  cumulative:  [{ rel_path: string, unified_diff: string }],
},
```

`incremental` compares vN with vN-1 and comes from `change.patch`, so it shows only the latest step. `cumulative` compares vN with the baseline and is recomputed from snapshots, so it shows the total drift from the original. Each array entry pairs a file's relative path with its unified diff.